**What Jotform does with submissions in Claude**

According to its Claude marketplace listing, the Jotform connector works with the responses a form collects, which it calls submissions. Users can view submissions in real time and filter responses using natural language. The listing also says they can summarize feedback, compare results, identify trends, uncover recurring themes and generate actionable insights from their form data.